**Routing the Claude client through a proxy using only SDK imports**

Setting a proxy for the `anthropic` Python SDK 1.x does not call for importing `httpx` or its fork `httpx2`:

```python
from anthropic import Anthropic, DefaultHttpxClient

client = Anthropic(http_client=DefaultHttpxClient(proxy="http://proxy.example"))
```

Whenever the SDK's own names can stand in for the HTTP library import like this, they are the recommended route. They sit on `httpx2` already and did not change in the move from 0.x. Besides `anthropic.DefaultHttpxClient`, the set includes `anthropic.DefaultAsyncHttpxClient`, `anthropic.DefaultAioHttpClient` and `anthropic.Timeout`.